Agents' adherence data is available from the Zoom Workforce Management API through the operation `listAdherenceAgents`:

```
GET /workforce-management/reports/adherence/agents
```

A list of all schedule agents comes from a neighboring path, through the operation `listScheduleAgents`:

```
GET /workforce-management/reports/schedules/agents
```

These two calls are the full contents of the Reports tag in the endpoint inventory that the Zoom plugin keeps in Anthropic's `knowledge-work-plugins` GitHub repository.